The GitHub connector is the optional tool connection in Claude Cowork's cloud cost anomaly workflow, listed alongside Snowflake and Datadog. Its job is to let Claude check what merged into the owning service, meaning the service responsible for the cost, around the date the spend changed.